**Showing zero instead of dropping a group (report-builder)**

The report-builder skill in Anthropic's Small Business plugin tells Claude to keep a group with no activity in the report as a zero row with a short note, rather than removing it. Its example is a location that sold nothing:

```
Sales by location:
  Salem      USD 18,200
  Eugene     USD 19,000
  Portland   USD 0        (no sales recorded this period)
```

The skill's reasoning is that "A zero is information; a missing row is noise." If the row vanishes, the owner assumes the data is broken and goes looking.